Message thread storage on the Messages API was short-lived by design of two timers. In the beta released November 2, 2026 (beta header `message-threads-2026-08-12`), the API kept the conversation on the server, and every later request carried just the new messages. The first timer was expiry: a thread expired 5 minutes after its last request. The second was deletion: a thread was deleted no more than 1 hour after its last use.